Hélène works twelve-hour shifts as a nurse and already uses Claude on her days off. She wonders whether she could handle her food shopping in the same conversation, and where she would find such a thing.

The Claude marketplace lists a plugin called Carrefour for grocery shopping through Claude. Its page is at claude.com/marketplace/plugins/carrefour, and it carries an "Add to Claude" link that opens in a new tab. The listing is written in French, and its tagline reads "Faites vos courses rapidement", which translates as "Do your shopping quickly". Below the tagline, the listing invites shoppers to put their requests to Claude with the line "demandez à Claude, Carrefour vous répond !", meaning "ask Claude, Carrefour answers you!" Hélène's first step is to open that page and follow the "Add to Claude" link.